**Could two turns of the same Claude Managed Agents session end up under different inference geographies?**

That depends on whether the session has a pin. With `inference_geo` set in the agent's `model` object, as below, the geography is fixed for the session's whole lifetime and can't change partway through:

```json
{"id": "claude-opus-5-6", "inference_geo": "global"}
```

Without a pin, every model request follows the workspace's default inference geo as it stands at the moment that request is served. A change to the default between two turns therefore applies to the later turn.

One caution for pinned sessions: the pin is rechecked against the workspace's `allowed_inference_geos` on each turn, and a session whose pin is no longer allowed refuses further turns.